**Q: Checking my math on the close packet's Payroll sheet: the Delta compares the ledger against net pay plus employer taxes, not gross pay. Do I have that right?**

A: You do. On the Payroll sheet produced by the month-end-prep skill in Anthropic's small-business plugin, the Delta column is the ledger amount minus (net pay + employer taxes), and it is flagged when it is above 0.50. The ledger amount comes from the Ledger payroll expense column, which takes the month's payroll expense lines from the ledger and matches them by date. Gross pay and employee taxes have their own columns on the sheet, but neither appears in the Delta formula. The sheet itself is included only when a payroll connector is connected.